One row in a results file can hide several attempts if the eval runner reruns failing cases, and the grade, transcript and usage in that row each came from some particular attempt. Someone about to tune a Claude-powered app needs to learn which one, and before that, whether reruns happen at all. `/claude-api hillclimb` raises both points with the developer while confirming that a runnable eval exists, ahead of the first round of changes.